# FAQ for admins finishing a Claude Code migration to Claude Enterprise

**When can we take developers out of the Claude Console org?**
Only after confirming that their Claude Enterprise access works. The migration has no automated rollback. Once it is validated, remove the migrated developers from the Console org or rotate their keys.

**What does removal switch off?**
It revokes the developer's Console login tokens and disables their Claude Code workspace key, which stops further Console billing from interactive use.

**Does it disable all of that person's API keys?**
No. Keys they created in other Console workspaces are untouched by removal. Review those and disable them yourself.

**Will our Console usage history appear in Enterprise?**
It will not. Reporting history starts fresh in the Enterprise organization. Export whatever Console analytics your historical dashboards need before cutover.

**Where do we see Claude Code reporting afterwards?**
Open Analytics in the Claude admin panel. For programmatic access, the Claude Enterprise Analytics API returns per-user engagement metrics, Claude Code activity (commits, pull requests, lines of code), and usage and cost data.

**Can a reporting script reuse its Console key?**
Console keys do not carry over. The Enterprise organization's Analytics/Admin API requires a new API key created in that organization.

**Why is our CI usage missing from Enterprise analytics?**
If the pipelines still run on Console API keys, their traffic continues to appear only in Console reporting.